**Parser crashes on a missing `md5`**

*My code reads `md5` from every item in the Compliance API's List project attachments response and just threw an error on a text document. Bug on my side?*

Your code assumes a field that not every entry has. The response has three top-level fields: `data`, `has_more`, and `next_page`. In Anthropic's example response, both entries inside `data` include `id`, `created_at`, `filename`, `mime_type`, and `type`. Only the `project_file` entry (a file upload) adds `size_bytes` and `md5`:

```json
{
  "id": "claude_file_01UaT9wBcDfGhJkLmNpQrSv7",
  "created_at": "2026-04-10T08:09:10Z",
  "filename": "dashboard_mockup_v1.pdf",
  "mime_type": "application/pdf",
  "size_bytes": 482133,
  "md5": "56367e4d2705cc9c025ad07424e944f0",
  "type": "project_file"
}
```

The `project_doc` entry (a plain-text document) in that example has neither field. Make both optional in your model, and look at `type` first. The endpoint serves Claude Enterprise organizations only.